Jasmine King's company manages its own encryption keys in a cloud key service, and she would like the data stored for a new Claude Platform Workspace to be encrypted with one of them. The feature for this is a customer-managed encryption key (CMEK), linked to the Workspace through `external_key_id`. Two things come first: CMEK must be enabled for her organization, and the key configuration is created with the External Keys API. She then passes that configuration's ID as `external_key_id` to the Claude API's beta Create Workspace endpoint, `POST /v1/organizations/workspaces`. The returned `BetaWorkspace` object carries the same field as a string or `null`. Once it is set, the Workspace's stored data is encrypted with the referenced key. Jasmine should pick the key carefully, since an attached key cannot be detached or replaced.